**A tool list made of plain functions**

A Claude agent's tool set can be an ordinary Python list of functions, as in the Claude Cookbook's November 24, 2025 compaction recipe for the Anthropic Python SDK:

```python
tools = [
    get_next_ticket,
    classify_ticket,
    search_knowledge_base,
    set_priority,
    route_to_team,
    draft_response,
    mark_complete,
]
```

Each function is made accessible to Claude where it is defined, by writing a docstring and adding a decorator above the `def` line. That decorator is `@beta_tool`:

```python
from anthropic import beta_tool

@beta_tool
def get_next_ticket() -> dict:
    """Retrieve the next unprocessed support ticket from the queue."""
    ...
```